**Troubleshooting: the fraud-review self-check raises an assertion error**

*Applies to:* the Claude Cookbook MongoDB Atlas fraud-review notebook for Claude Managed Agents, written in Python with `pymongo`.

*Symptom:* after reading decisions back from MongoDB, the notebook stops on an `assert` and does not print `self-check OK`. The asserts exist so that a run with an unexpected result fails loudly.

**`expected all 5 lanes decided`.** Lanes are the case categories, and `clean_approve`, `clear_reject`, `high_value`, `ring` and `structuring` must each be decided. The message lists the lanes that it saw.

**`expected ... decisions, got ...`.** There must be one decision for each pending transaction. Confirm that the read-back is limited to this run, since the decision and audit collections are append-only:

```python
decisions = list(db["transaction_decisions"].find({"created_at": {"$gte": run_start}}, {"_id": 0}))
audits = list(db["audit_events"].find({"timestamp": {"$gte": run_start}}, {"_id": 0}))
```

**`expected >=1 escalation`.** No audit event has `event_type` equal to `escalated_to_human`, the event that a human-reviewed case receives.

**The `AUTO_APPROVE` assert.** With `AUTO_APPROVE` on, a stand-in reviewer agrees with the agent except on `txn-review-struct`, and that seeded override must be visible. An override is an escalation whose `event_data` has a `human_decision` different from its `recommended_decision`. In an interactive run, zero overrides is expected when you concur on every escalation.

*To inspect a suspect case,* query by its `transaction_id`. Read `lane` and `status` from `transactions`, then `decision`, `reviewed_by` and `confidence_score` from `transaction_decisions`, then `audit_events` sorted by `timestamp`. The transaction's `mandate_id` leads to its entry in `mandate_receipts`. For comparison, the published run showed `reviewed_by=human` for `txn-review-struct` and an escalation event with `severity=warning`.